A developer at a publishing house has been asked to write a script that adjusts how much staff can spend on Claude. Before writing any of it, he needs to know two things: whether his company qualifies, and who can give him credentials.

Eligibility depends on the account type. The spend limits features of the Claude Enterprise Admin API are available to Claude Enterprise organizations. The credential is an Admin API key with the spend limits scopes, where scopes are the permissions attached to a key. The organization's Primary Owner creates that key, so the developer's first step is to ask that person and to specify the spend limits scopes in the request. The Admin API then supports reading each member's effective limit, its origin and spend so far this month, setting or clearing per-user overrides, and approving or denying increase requests.